One tool is listed for the B12-powered plugin in the Claude marketplace that creates websites and web apps from a project name and a description. Under the heading Tools on the claude.com page for Website Generator by B12, the count is exactly one, and the tool's identifier is `generate_website`.